**Offering users ready-made workflows from an MCP server**

You may want the people using your app to reach a predefined workflow easily and start it whenever they choose. Since those users are the ones being served, control over the trigger should sit with them. A Model Context Protocol (MCP) server has three core primitives, which are tools, resources and prompts, and the guideline for this purpose is to build the workflow as a prompt.